**Two roles of `tunnel-gateway` in release 3.0.0**

`tunnel-gateway` had a double job in release 3.0.0 of the Claude Enterprise MCP tunnel stack, published on December 15, 2026. It was the proxy image, and it also ran the setup component, the part of the stack that can create a certificate authority (CA). The image shipped at version `v1.0.0`, and the release listed it once, under a single digest.